**Q: Day one with Claude Code, nothing set up yet. What's the order of operations?**

There are three steps from zero to a working Claude Code session. First, install Claude Code. Second, sign in. Third, ship your first change. The first-day path therefore goes past setup and ends with a change that you have shipped using the tool. Claude Academy links to a guide for this sequence, called "Your first day", which is hosted on code.claude.com.